**Q: What makes an NDA bad enough that the commercial-legal plugin says to stop altogether?**

That result is RED, "stop, talk to legal first". The nda-review skill in Anthropic's commercial-legal plugin (claude-for-legal repository) assigns it in two situations: the NDA hits a position on the team playbook's "never accept" list, or the structure of the agreement is incompatible with the team's standard posture.

The skill gives three examples. A one-way NDA is RED where the team's playbook requires a mutual one. A perpetual term is RED where the playbook caps the term at a finite period. Governing law that appears on the playbook's "never" list is also RED. Each example depends on what that team's playbook says.